A bicycle mechanic spends the afternoon with grease on both hands, truing wheels, and wants to think through a plan for hiring a second employee. Stopping to wipe down and type each thought on a phone breaks the work and the thinking alike. Claude's voice mode fits this situation. It lets a person hold a complete spoken conversation with Claude: the mechanic says the prompt aloud and listens to Claude's answer, with no typing and no reading. Thinking out loud to develop an idea is one of the things voice mode is particularly useful for. The mechanic could also use it in the morning for a briefing on what is coming up that day, to learn a new topic while commuting, exercising or doing chores, or to rehearse an important conversation, such as the interview with a job candidate.